**`claude_academy_inference_enabled`**

`claude_academy_inference_enabled` is the update type for the organization setting that lets members use Claude in Claude Academy. The Claude API returns it from `GET /v1/compliance/activities`, as an entry in the `updates` array of a `ClaudeOrganizationSettingsUpdated` activity, to record that the setting was changed. The entry's `current_value` and `previous_value` are each optional and contain a boolean or null.

```json
{
  "type": "claude_academy_inference_enabled",
  "current_value": true,
  "previous_value": false
}
```